A hardware store's Python project advisor, running on Claude Opus 5.6, helps a customer plan a deck. When the customer asks about delivery, the code tries to add a scheduling tool to the ongoing chat, and the SDK rejects the turn.

The chat uses the SDK helper for message threads, a beta Messages API feature that briefly keeps the conversation on the server so that later requests carry only new messages. Once a thread has a response, the helper refuses any turn that changes `system` or `tools`. Two routes lead to new values: start a new thread from the helper's `params`, or call `fork` and then `update` the fork before its first turn.

Either route sends the whole conversation in a new create request. On Claude Opus 5.6, the change invalidates earlier `thinking` and `redacted_thinking` blocks and can cause a 400, so a conversation containing them should go through `params` with those blocks removed.